Priya has just taken over administration of her company's Claude API organization. A colleague set up several roles before leaving, and a new hire is about to be assigned one of them. Before she approves it, Priya wants to know exactly what that role allows a person to do.

The Claude API answers this with the List RBAC Role Permissions endpoint, documented in the beta organization part of the API reference. RBAC stands for role-based access control, and this endpoint lists the permissions that an RBAC Role grants. It is a GET request, with the role's ID placed in the path:

```
GET /v1/organizations/rbac_roles/{rbac_role_id}/permissions
```

Priya replaces `{rbac_role_id}` with the ID of the role in question and sends the request. The same reference page names the `BetaRBACRolePermission` object, under the heading Beta RBAC Role Permission.